Eager to start, a developer plans ten rounds of tuning on the glossary used by a Claude-powered sailing-lesson tutor. He has not confirmed that the eval's runs load the glossary, and the score at the top of the dashboard comes from a summary script that nobody has reviewed.

Eval hill-climbing (`/claude-api hillclimb`) puts two checks ahead of the first round. First, prove that the mechanism being tuned is wired in, meaning that the eval runs really exercise the glossary. Second, prove that the headline score recomputes from the raw per-case results. He works the number out from the individual case records and compares it with the dashboard.

Skipping these checks risks tuning against a disconnected mechanism or a mis-aggregated number. The loop would then "improve" an artifact of the measurement and ship nothing.